A runner who logged months of workouts on a training-plan website adds its connector in Claude and finds an empty account. The developer had registered a second OAuth app in the Claude Console just for the connector, thinking it tidier.

The cause lies in how signing in with Claude (beta) identifies people. Each OAuth app gives a person a different identifier, called `sub`. The website's app and the connector's app reported two different `sub` values for the same runner, and the backend treated them as two people.

One OAuth app should serve both the product and the connector. The developer opens the website's existing app, makes sure that it has a redirect URI pointing to the authorization server, and uses it for the connector. On a live app, a new redirect URI can start a review, which can limit sign-in to test users.